A woman who makes beeswax candles has photographed one on her kitchen counter, and the toaster and tiled wall behind it spoil the picture for her online shop. She wants the candle alone, with nothing behind it, so she can place it on any color she likes.

Background Remover, a plugin in the Claude marketplace, is made for this job. It cuts the subject out of a photo or image and delivers it on a transparent PNG, an image file in which the area around the subject is see-through. Product shots are one of its listed uses, along with stickers, profile pictures and designs.

One condition applies to her: the plugin works on photos and images from the user's MegaScenes library, so her candle photo needs to be in that library. She gets the plugin through the "Add to Claude" link on its marketplace listing.